Priya maintains a billing service alone, and her week with Claude Code keeps producing different frustrations. A migration she started on Monday needs to continue on Thursday, two tasks she runs at once edit the same files, and she wants a nightly CI job to use Claude too. Claude Code's common workflows have an answer for each. Resuming previous conversations lets one task span multiple sittings. Running parallel sessions with worktrees keeps concurrent edits from colliding. Piping Claude into scripts serves CI and batch processing. Three more workflows round out the set: prompt recipes for exploring code, fixing bugs, refactoring, testing, PRs and documentation; planning before editing, so she can review the approach before Claude starts the work; and delegating research to subagents, which keeps her main context clean.